Halfway through a Claude Enterprise pilot at a publishing house, Tom is tempted to fix one setting on its own and move on. He worries that the quick change will disturb choices he made earlier, but he has no way to see the connections.

His worry is well placed. The five decisions behind a Claude Enterprise rollout, which are Structure & Identity, Access, Governance, Spend, and Visibility, depend on each other, so changing one setting can cascade across the others. The Claude Academy course "Deploying Claude Enterprise with Confidence" walks through the five in the order of those dependencies. It also teaches learners to read how the decisions connect and to predict the cascade, which lets Tom think a change through before making it.